**`requestState` must be validated**

`requestState` is state that a Model Context Protocol (MCP) server hands to the client and gets back on a later request, under proposal SEP-2322, created 2026-02-03. Because the value passes through the client, a malicious or compromised client could try to modify it. The aims could be to alter server behavior, bypass authorization checks, or corrupt server logic. To mitigate this, SEP-2322 requires servers to validate `requestState`. The current MCP specification is authoritative for the requirements in force.